`Anthropic::VertexClient::DEFAULT_VERSION` and `Anthropic::BedrockClient::DEFAULT_VERSION` are constants that the Claude Ruby SDK removes in its release for Claude API version `2026-10-21`. A Ruby integration upgrading from API version `2023-06-01` can no longer refer to either constant, so any code that reads one of them has to be changed as part of the upgrade.